**Q: Wouldn't it be tidier to keep one "time used" field at the top of my Claude conversation and overwrite it every turn?**

It would look tidier, but it breaks prompt caching. Overwriting that field changes earlier content, and the cached prefix of the prompt then no longer matches. Append the clock after the newest user message instead, and never rewrite what was already sent. If the task has a time limit, show the elapsed time against that limit. The preferred form is a new message, a mid-conversation system message where the Claude model accepts one. Otherwise put the clock at the end of the newest user message and leave the older clocks untouched.